**Decision guide: matching a task to Desktop Commander's stated uses**

The Claude marketplace listing for the Desktop Commander extension says that it joins local filesystem access with full terminal control, so that technical tasks, from organizing repositories to creating complete applications, can be handled through natural language. To check whether a task fits, compare it with the four uses that the listing names.

- **Is something new being made?** Building from scratch covers creating features and applications with simple commands.
- **Does the task concern servers, system configuration or processes?** That is managing development environments, which the listing describes as setting up servers, configuring systems and handling processes.
- **Is the goal to keep project details and technical specifications in order?** The listing calls this managing context and documentation.
- **Is there an unfamiliar repository to learn?** Exploring existing codebases and projects means navigating and understanding complex repositories.

Next, consider which of the two capabilities the task leans on. The listing gives tool names without assigning them to particular uses, but the names themselves separate into a filesystem side and a terminal side.

On the filesystem side, nine tools deal with files and directories: `list_directory`, `create_directory`, `get_file_info`, `read_file`, `read_multiple_files`, `write_file`, `write_pdf`, `edit_block` and `move_file`.

For the terminal side, seven tools deal with processes and sessions: `start_process`, `interact_with_process`, `read_process_output`, `list_processes`, `list_sessions`, `kill_process` and `force_terminate`.